# How to Start Using Personal Finance in Claude

Personal Finance in Claude lets a user connect bank and card accounts and then ask Claude about their money. These steps follow Anthropic's announcement of the beta, dated November 5, 2026.

1. **Check the plan and country.** Anthropic said the beta would start rolling out that week on the Pro, Max, and Ultra plans in the US.
2. **Look in the sidebar.** Getting started depends on Personal Finance appearing in the Claude sidebar. Once it is there, open it.
3. **Connect one account.** Anthropic's instruction for a new user is to open the feature and connect one account.
4. **Sign in to the bank yourself.** The connection is made when you sign in to your own bank. Claude doesn't ask for your bank password and doesn't see it.
5. **Ask a question.** Phrase it however you naturally would. Claude draws on your balances and transactions to answer, and it replies in everyday language.
6. **Ask about unfamiliar words.** If a term is new to you, Claude can explain it.

A connection does not have to be permanent. Any account you have linked to Personal Finance can be unlinked at any time.